Two jobs at a community radio station call the Claude API from Google Cloud. One is a long-lived Python server that writes show blurbs. The other is a bash loop that tags the archive and grabs its credentials once at the top. The volunteer maintaining them asks which will outlive its tokens.

Both use Workload Identity Federation (WIF), where a Google identity token is exchanged for a Claude API access token. Google identity tokens expire after roughly 1 hour. The Python server is covered when it gives the Anthropic SDK a token provider through `identity_token_provider`: the SDK calls the provider again and repeats the exchange automatically before expiry. The bash loop has no such help. If it runs longer than the access token's `expires_in`, a value in seconds returned by the exchange, it must refresh on a timer and repeat the exchange at `POST /v1/oauth/token` itself.